3Pillar Global and A.Team both appear in the Select tier of the Claude Service partners directory on claude.com. 3Pillar Global's listing says it provides technology consulting and full-lifecycle software development for high-growth companies. A.Team says it builds intelligence systems that embed into a client's existing workflows, learn from the client's decisions and get smarter with every business cycle.